An organization handling protected health information (PHI) on the Claude API can have data retained under safeguards for that PHI; this arrangement is HIPAA readiness, and it does not need to be paired with a second one. Keeping prompts and responses out of storage at rest once a response returns, apart from legal compliance or combating misuse, is what zero data retention (ZDR) provides. Feature coverage differs between them: context editing, for example, qualifies for ZDR only.